**When the PDF Viewer plugin fits**

Anthropic's PDF Viewer plugin, in the anthropics/knowledge-work-plugins repository, is intended for interactive, visual workflows. It suits cases where the user wants to see a document, mark it up and download an annotated copy. Its README advises against using the plugin when the goal is only to summarize a PDF or extract its text, explaining that Claude can read PDF files natively and that this is faster for pure ingestion.